The `citations` field of a `text` block is subject to a role check in Claude API version `2026-10-21`. When the block sits in a `user` message and its `citations` value is non-empty, the request fails validation with HTTP 400, error type `invalid_request_error`. Three things combine to trigger the rule: the API version, the `user` role of the message, and citations that have content in them.